**How a Site Records an Adverse Event Under the clinical-trial-protocol Skill**

These steps follow the adverse event (AE) reporting procedure that Anthropic's clinical-trial-protocol skill (anthropics/healthcare repository) writes into subsection 8.3.5 of its preliminary protocols, which still require professional review.

1. **Receive the report.** Participants are told to report every new symptom, health problem or change in health status immediately, and they carry a wallet card with a 24/7 contact number.
2. **Enter it in two places.** Within 24 hours of becoming aware of the AE, the site documents it in the participant's medical record, which serves as source documentation, and in the electronic Case Report Form (eCRF).
3. **Name the event.** The AE term starts with the participant's own words, which are then translated into medical terminology.
4. **Complete the remaining fields.** These are the start and stop dates; severity as a Common Terminology Criteria for Adverse Events (CTCAE) Grade from 1 to 5; seriousness, a yes or no on whether serious adverse event criteria are met; relationship (Not Related, Unlikely, Possible, Probable or Definite); action taken with the intervention; outcome (resolved, resolved with sequelae, ongoing or fatal); and treatment given.
5. **Code the event.** Every AE is coded with the Medical Dictionary for Regulatory Activities (MedDRA). The protocol states the version, and the skill offers 25.1 only as an example. A Lowest Level Term (LLT) and a Preferred Term (PT) are assigned, along with a System Organ Class (SOC) for analysis.

Reporting can continue past the end of follow-up. If a participant contacts the site after the 30-day follow-up period with an event potentially related to the intervention, the skill treats it as a late-onset event and has it reported as an AE.